Setting `ANTHROPIC_CONFIG_DIR` tells a Claude API SDK which folder holds the profile written by the Anthropic CLI (`ant`). Use it when the SDK reads a different config folder from `ant` and answers with a 401 or a credential error despite a completed `ant auth login`. The value to use is the `Config dir` reported by the status command:

```sh
ant auth status                                    # note the Config dir value
export ANTHROPIC_CONFIG_DIR="<Config dir value>"
```